**ngrok for local testing of the Zoom chatbot example**

ngrok is the tool that the Zoom plugin's Team Chat chatbot setup guide (anthropics/knowledge-work-plugins) uses to expose the locally running bot. The guide installs it globally with npm, starts the bot's server, and then runs ngrok against port 4000 in a new terminal. The last step is to copy the HTTPS URL that results, for example `https://abc123.ngrok.io`.

```bash
# Install ngrok
npm install -g ngrok

# Start your server
node server.js

# In a new terminal, expose with ngrok
ngrok http 4000
```